An empirical evaluation measures a Claude customer support chatbot against the success criteria that you defined for it. A strong one gives you the basis for optimizing the chatbot's prompts, which often need testing and optimization before they are production ready. To judge readiness, run the evaluation as a systematic process that uses both quantitative and qualitative methods.